**Artifact publishing and network shares in Claude Code**

Artifact publishing in Claude Code refuses a file on a network share as of version 2.1.284. Two forms count as a network share: a `\\host\share` path and a `/net` automount. One exception exists. The file is not refused on these grounds if it is on a mapped network drive that was added with `--add-dir`.